Grace runs a solo IT support practice with three billing patterns: single repair jobs, clients charged on a repeating schedule and clients on an ongoing plan. She also tracks hours that must end up on a bill.

The invoices feature of the Bonsai plugin for Claude lets her create one-off, recurring or subscription invoices, add line items, and bill her tracked time. Line items are the individual charges listed on an invoice. Bonsai says invoices are ready as soon as the work is done. With Bonsai connected to Claude, Grace asks in a sentence, on the model of Bonsai's example "Invoice Acme for 10 hours at $150." Among the plugin's listed tools are `create_invoice` and `create_invoice_item`.